**Isn't the 30-day retention rule new with Claude Fable 5.2? I thought dropping back to 5.1 or 5 avoids it.**

Dropping back doesn't avoid it. Claude Fable 5.1 (`claude-fable-5-1`) is itself a Covered Model, a designation that requires 30-day data retention. An organization configured for zero data retention (ZDR) gets `400 invalid_request_error` when calling it, and the same error occurs on Claude Fable 5.

Claude Fable 5.1 carries one exception: ZDR is allowed only if Anthropic has expressly authorized it. Without that authorization, a ZDR organization should expect the 400. When this error shows up on `claude-fable-5-1`, check the organization's retention setting as a possible cause.